Two questions about a company concern what it already relies on: which products it uses, with dated records of technology adoptions, and which service providers it works with for which workloads. Draup lists the first under "Technology" and the second under "Outsourcing and deals". Both are answered from Draup's proprietary data by Draup for Sales, a plugin for B2B sellers in the Claude marketplace.